**Q: After years of quoting jobs, I'd bet the line worth most in any customer call is when they let slip what they paid before. Does Anthropic's proposal-builder skill see it that way?**

It does. The skill, part of Anthropic's Small Business plugin, calls this a budget signal and lists it among the things Claude should look for in call and meeting transcripts. Its discovery extraction reference gives the example "Last time we paid around 8" and describes it as "the most valuable sentence in the transcript." The structured summary that the skill produces from discovery has a dedicated line for remarks like that:

```
Budget signal: <anything said about money>
```